**`medium` and `low` effort on Claude Sonnet 5**

The `medium` and `low` values are the two lower levels of the effort parameter, the Claude API setting that balances intelligence against token spend. On Claude Sonnet 5, `medium` is good for cost-sensitive use cases that must cut token usage and can trade away some intelligence. The `low` level is meant to be reserved for short, scoped tasks and for latency-sensitive workloads that are not intelligence-sensitive.